**Q: Doesn't tax-season-organizer just apply the tax rates to my profit so far this year?**

No. The skill in Anthropic's Small Business plugin runs its estimated-tax math on projected full-year net profit, not on the year-to-date (YTD) figure. Claude annualizes first:

```
annualized net = YTD net ÷ months elapsed × 12
```

As an illustration, USD 60,000 of net profit over six months annualizes to USD 120,000. Claude shows both the YTD and the annualized figures, each labeled. One exception applies: for a seasonal business, the skill tells Claude to ask the owner rather than straight-line the number.